# Incident review: `invalid_grant` after connecting an authorization server to Claude Tag

**What happened.** A team connected its authorization server through Claude Tag's **Federated agent access**. Claude's first request failed with `injection failed` and HTTP 502. The server's log showed a `POST` to the token endpoint answered with a 4xx and the typical body for this failure:

```json
{"error":"invalid_grant"}
```

The server had refused Claude's identity token as a JWT bearer assertion, meaning a signed token presented in exchange for an access token.

**A dead end.** An engineer added explanations to `error_description`, hoping they would surface in the thread. Claude doesn't read that field, so the team moved the detail into the server's log.

**Root cause.** The endpoint demanded client credentials for every grant. Claude sends no `client_id` and no client secret. Its request is a form-encoded `POST` carrying `Accept: application/json`, `grant_type=urn:ietf:params:oauth:grant-type:jwt-bearer`, the token in `assertion`, and `resource` and `scope` when they are set. The team changed the endpoint to accept this grant without client authentication.

**A gap found on the way.** The server had no subject check, and nothing had flagged it, because the console's connection check doesn't run for token endpoints. A server must accept only your own agents' full subjects, or at minimum require the **Subject prefix** shown in the **Connect an authorization server** dialog, which has the form `wimse://identity.anthropic.com/org/<your organization ID>/agent/`. Pinning the `iss` and `tenant` claims is the same check. The team added the prefix rule.